**Quick check: a Managed Agents deployment run has only two possible trigger types, right?**

Yes. In the Claude API beta's Deployment Runs reference, `BetaManagedAgentsTriggerType` states what triggered a deployment run, and it takes one of two string values:

```
BetaManagedAgentsTriggerType = "schedule" or "manual"
```

A value of `"schedule"` marks a run that the deployment's cron schedule fired. The other value, `"manual"`, marks a run that was started manually by creating a session directly against the deployment. A separate type, `BetaManagedAgentsTriggerContext`, also describes what triggered a run and adds trigger-specific metadata.